On a wiki page, a developer of a moving-company quote assistant tracks which options a newly added model tolerates. The self-hosted Claude Managed Agents server can't read a wiki, but the model's `models.settings` entry in the settings file holds the same facts in five capability fields:

```yaml
models:
  settings:
    mover-model:
      fast_supported: false
      inference_geo_supported: false
      forced_tool_choice_supported: true
      system_message_supported: false
      effort_supported: false
```

`fast_supported` says whether the model accepts `speed: "fast"`, and `inference_geo_supported` does the same for `inference_geo`. `forced_tool_choice_supported` covers a request that forces the model to call one tool. `effort_supported` covers an effort level.

`system_message_supported` decides whether sessions on the model accept `system.message` events. It should be `true` only after the developer confirms that the inference provider accepts a `system`-role message on this model, since a refusal fails every later turn of a session that received the event.